**Q: I'm new to this area and saw the phrase "research taste" used about an AI model. What does Jane Street mean by it?**

In Anthropic's case study, "research taste" is the quality that sets Claude Fable apart for Jane Street, a global trading firm. The term means the judgment to pursue reasonable strategies and produce thoughtful work. The case study follows that definition with three observations about Jane Street's agents: they check their own work, they take on more complex projects, and they stay focused on long-term goals. As the agents' results become more reliable, the firm is bringing them deeper into its research.